**Q: One of our `anthropic_federation_rule` resources has a value in `archived_at`. That means it no longer hands out tokens, correct? What else can I read off it?**

That's right. In the Anthropic Terraform provider (public beta), `archived_at` is a read-only attribute, and when it is set the rule is archived and rejects token exchange. To see who archived it, read `archived_by_actor_id`, a tagged ID starting with `user_` or `svac_`. The attributes `created_by_actor_id` and `updated_by_actor_id` use the same format for the actor that created the rule and the one that last updated it.

The remaining read-only attributes are `id` (the rule's tagged ID), `issuer_name` (the issuer's display name at read time), `created_at`, `updated_at` and `workspace_ids`.